Applications that send large prompts to the Claude API have reason to watch their input token allowance. The ceiling for any rate limit period arrives in the response header `anthropic-ratelimit-input-tokens-limit`. The balance before rate limiting is not an exact count, since it is rounded to the nearest thousand, and it arrives in `anthropic-ratelimit-input-tokens-remaining`. The time of full replenishment is formatted as RFC 3339 and arrives in `anthropic-ratelimit-input-tokens-reset`.